Browsers and Anthropic's back end need different hosts when OAuth is split across a Claude Platform MCP tunnel (research preview). The browser goes to `https://<your-allowlisted-host>/authorize`, given as `authorization_endpoint`. The back end uses `https://auth.<tunnel-domain>`, given as `issuer`, with `/token` on that host as `token_endpoint` and `/register` as `registration_endpoint`. `code_challenge_methods_supported` holds `["S256"]`. Your authorization server publishes all of these values in its `/.well-known/oauth-authorization-server` response.